A genealogy site sends its overflow requests to Claude Opus 5 whenever its main route is busy, and the developer wants that backup path to use Claude Fable 5.2. She has blocked out a week to rewrite the client and the record-lookup tools.

A full rewrite isn't needed, because Claude Fable 5.2 uses the same Messages API and tool use patterns as Claude Opus 5. Whether regular traffic or a fallback path is moving, the first edit is the model string, shown here in Python:

```python
model = "claude-opus-5"  # Before
model = "claude-fable-5-2"  # After
```

Her week is better spent on the differences between the two models. For example, Claude Fable 5.2 returns a 400 error for `thinking: {type: "disabled"}` and for a `tool_choice` of `any` or `tool`, and it requires 30-day data retention.